Dele leads analytics at a sports club. He doesn't want to chat with an agent. He wants to state the finished product, say how it will be judged, and have the agent get going.

That is a `user.define_outcome` event in the Claude API's beta Managed Agents. Placed in the `initial_events` of Create Deployment (`POST /v1/deployments`), it defines an outcome for the agent to work toward, and the agent begins work when it receives the event. The `description` is the task specification, meaning what the agent should produce. The `rubric` says how to grade the outcome, and it is given as text or as a file reference.

```json
{
  "type": "user.define_outcome",
  "description": "A one-page attendance report for the season",
  "rubric": {
    "type": "text",
    "content": "Covers every home match. Names the three best-attended games."
  }
}
```